**Which content block fits a help-center bot that cites its articles?**

Picture a support bot that searches a company's help articles, picks the best matches and asks Claude to answer from them while showing which text the answer cited. That design is retrieval-augmented generation (RAG) with citations: the application does the retrieval and Claude does the generation. For handing the retrieved text to Claude, the Claude API provides the `search_result` content block. The developer supplies the text in each block, along with a source and a title. Go developers fill in `anthropic.SearchResultBlockParam` from the Anthropic Go SDK to create one.